`call_id`, `call_history_uuid` and `call_element_id` are the call identifiers that a Zoom Phone integration should persist so that it can correlate records, says the `build-zoom-phone-integration` skill in the partner-built Zoom plugin of Anthropic's knowledge-work-plugins repository. The next step in the skill's lifecycle is migration-safe data mapping (v1 -> v2 -> v3), which includes handling renamed fields.